Kwame's insurance-claims script passes Claude a link to each damage photo instead of the photo's contents. It ran fine last week. Today each call comes back as HTTP 403, though the links still open in his browser.

On the Claude Messages API (`POST /v1/messages`), the response body's `error.details.error_code` explains it: `organization_media_urls_disabled`. An admin of his organization has turned off URL sources in the Console, so a request cannot give an image or a document by URL. The links are fine, and the person to talk to is that admin.

A similar-sounding code has a different origin. `organization_url_fetch_disabled` (HTTP 400) means Anthropic, rather than an admin, has turned off URL image and document sources, the `web_fetch` tool and `mcp_servers` for the organization.